**`has_more`, `next_page` and `page` in the usage report**

`has_more` and `next_page` are the pagination fields in responses from `usage_report/messages`, the usage endpoint of Anthropic's Admin API (called with an `sk-ant-admin...` key). `has_more` tells whether further data exists beyond the current page. `next_page` holds the value to send back as the `page` query parameter on the following request. Every other parameter, such as the time range and bucket width, stays the same. In this Python fragment, `response` is the parsed JSON of the previous call and `params` is the original parameter dictionary:

```python
if response.get("has_more", False):
    current_params = params.copy()
    current_params["page"] = response.get("next_page")
```